**Q: During bursts `cma-dispatcher` stops pulling from the queue for a while even though work is waiting. What throttles it?**

A: The limit is most likely `-max-concurrent-handoffs` (environment variable `CMA_DISPATCHER_MAX_CONCURRENT_HANDOFFS`). `cma-dispatcher` from anthropics/anthropic-cli provisions at most that many CMA sessions at a time, and its loop doesn't poll the work queue while that many handoffs are in flight. A handoff is the process of getting a session to a running sandbox pod that collects its work item. The default of `0` makes the dispatcher read the warm pool's replicas as the limit, or use 8 when that read fails. To set the number yourself:

```sh
cma-dispatcher serve -max-concurrent-handoffs 16
```